**What each cleanup action removes, and what it leaves behind**

Several actions around risk detection in self-hosted Claude Managed Agents sound like "make it go away", yet each removes something different. Risk detection is the feature that reviews agent sessions, stores the reviews in your database and flags risky sessions.

| Action | Removes | Leaves or risks |
| --- | --- | --- |
| Delete a session | The session | Its reviews stay, and by default they never expire. |
| Set `risk_detection.retention_age` and apply the change | Reviews and past checks, after the chosen time | The deletion is irreversible. |
| **Dismiss session** (`admin` only) | The flag, for the whole workspace | It can't be undone, and a later review can flag the session again. |
| Remove an address from `mail.recipients` and apply the change | Email to that address | An empty list keeps the server from starting. |
| Remove the `mail` section | All risk detection email | This is the way to stop email entirely. |

**Stored reviews.** `risk_detection.retention_age` (environment variable `CMA_RISK_DETECTION__RETENTION_AGE`) has no default value, and without a value nothing is deleted. Clearing out old sessions won't reduce the number of stored reviews.

**Dismissal and automatic pause.** A High risk session counts toward automatic pause if it was created in the last 24 hours. Dismissing it takes it out of that count. Automatic pause is something only an administrator can turn on.

**Email.** Besides reporting new high-risk sessions after a daily check, risk detection sends an email when it pauses an agent. A recipient who wants to stop receiving mail asks an administrator to edit `mail.recipients`.